Could Anthropic switch off versioning, rewrite the bucket policy, or edit the lifecycle rules on your Amazon S3 bucket? With customer-owned storage in the Enterprise Frontier Safeguards (EFS) beta, it can't do so through the access you grant. Some of that access allows deletes, such as the maintenance role adding delete markers, but changing any of those three settings is outside what Anthropic's roles can do.